`todoSchema` is the JSON Schema in the TypeScript version of the Claude Agent SDK's TODO tracking example for structured outputs. It describes an object with two required fields: `todos`, an array, and `total_count`, a number. Each array item has the strings `text`, `file`, `author` and `date` and the number `line`. Only `text`, `file` and `line` are required per item.

```typescript
const todoSchema = {
  type: "object",
  properties: {
    todos: {
      type: "array",
      items: {
        type: "object",
        properties: {
          text: { type: "string" },
          file: { type: "string" },
          line: { type: "number" },
          author: { type: "string" },
          date: { type: "string" }
        },
        required: ["text", "file", "line"]
      }
    },
    total_count: { type: "number" }
  },
  required: ["todos", "total_count"]
};
```